**Q: Is the `anthropic-version` header mandatory when retrieving a spend limit increase request? Which value?**

For the Claude API's beta Get Spend Limit Increase Request endpoint, `anthropic-version` is an optional header whose value is a string. Anthropic's curl example sends it anyway, with the value `2026-10-21`:

```bash
curl https://api.anthropic.com/v1/organizations/spend_limit_increase_requests/$SPEND_LIMIT_INCREASE_REQUEST_ID \
    -H 'anthropic-version: 2026-10-21' \
    -H "Authorization: Bearer $ANTHROPIC_API_KEY"
```

To match the example, include `anthropic-version: 2026-10-21` as written above. The other header in the command, `Authorization`, carries the API key, and the shell variable in the URL holds the ID of the request you are retrieving.